The async tools feature of the Claude API lets a developer answer a slow tool call right away and deliver the actual result afterward. Which models support it is reported by `async_tools.supported`, inside each model's `capabilities` object in the Models API. A value of `true` doesn't promise that every async request goes through. The API can still reject one, for example when the call can't be async or when the organization has HIPAA readiness enabled.